Writing the caption for an Anthropic portal button in a meeting-summary app, a developer types "Apply for programs and zero data retention here" and pauses, unsure whether the second half is true.

The button produces a Claude Platform enrollment link, which sends an end customer to the Verification Portal to connect their user profile to their Anthropic organization. Whether it is also the route to zero data retention (ZDR) depends on what Anthropic has communicated. End customers apply for ZDR from this link if Anthropic has told the platform that they do. Without that word, the caption should leave ZDR out.

If Anthropic has said so, ZDR still needs separate handling, because it has its own conditions and its own status field. Before giving ZDR to a customer who applied, the app checks that their data retention exemption is `active`.